The write-spec skill, part of Anthropic's product-management plugin, lists five common mistakes in user stories. A story can be too vague ("As a user, I want the product to be faster"), or solution-prescriptive, naming a UI widget instead of the need ("As a user, I want a dropdown menu"). It can state no benefit ("As a user, I want to click a button"). It can be too large ("As a user, I want to manage my team") and need breaking into specific capabilities. It can also have an internal focus: refactoring the database is a task, not a user story.